**Q: I got the Claude Cookbook customer service bot running and it "cancelled" an order. Is it ready for my real customers?**

Not as written, since nothing real was cancelled. The recipe "Creating a customer service agent with client-side tools" (published April 3, 2024, for the `anthropic` Python SDK) runs on simulated data: two hard-coded customers, C1 and C2, and two hard-coded orders, O1 and O2. Its cancellation function simply returns `True` for those two order IDs and `False` for any other.

The recipe suggests two ways to extend it. First, integrate the tools with your actual customer database and order management system, so that the functions behind `get_customer_info`, `get_order_details` and `cancel_order` interact with real records. Second, add more tools to handle a wider range of customer service tasks than those three cover.